**Q: Once a customer has agreed to a Zoom Cobrowse session, I assume only the agent should be able to close it. Is that the recommended setup?**

No. The co-browsing guide in the partner-built Zoom plugin (anthropics/knowledge-work-plugins on GitHub) recommends allowing the customer to end the session at any time. That advice sits under its customer consent practice, which also says to get explicit consent before starting.

A second practice in the same guide, clear privacy disclosure, covers what the customer is told. You should inform the customer what the agent can see, and display a banner that reads "Agent is viewing your screen". Both practices are for support sessions built on the Zoom Cobrowse SDK, in which an agent views and assists the customer's browser in real time.